**If I pass only the `type` for compaction, what behavior do I actually get?**

*Experienced with the Claude Messages API, new to this beta. I dislike hidden defaults.*

There are three, one per optional field. Take this edit in `context_management.edits`, sent with the beta header `compact-2026-01-12`:

```json
{"type": "compact_20260112"}
```

Threshold compaction, the automatic summarizing of older context, then starts when input reaches 150,000 tokens. The API does not pause once the summary is written, because `pause_after_compaction` is `false`, so Claude continues its response with the compacted context. And since `instructions` is `null`, the summary is written with the default summarization prompt of whichever model you called. Those default prompts differ from model to model.